`budget_tokens`, the fixed thinking budget for extended thinking on the Claude API, is part of the cached prompt. A request that carries a different value from earlier requests therefore makes cached messages miss, and cache hits drop to zero. Choose one `budget_tokens` value and keep it the same for the whole conversation.